Each time a user takes a turn with an Office agent (the Claude add-in for Microsoft Office), the custom OpenTelemetry collector receives a tree of parent and child spans, drawn from at most five span types. The tree covers the prompt, model calls, tool executions, file uploads and context compaction. An auditor looking for the data users generated, such as prompt text or document URLs, should look at the attributes that the span schema tags as [content], since those make up the audit payload.